Does your inference provider, proxy, or model gateway reject compaction requests? If so, long sessions fail once self-hosted Claude Managed Agents has been upgraded from 0.17.0 or earlier, unless you add some configuration. Take the context window of each model that you use, multiply it by 0.6, and pair the resulting token count with the model ID. These pairs are listed under `compaction.summary_triggers`.